# How to Define and Test Tools on an MCP Server in Python

The Model Context Protocol (MCP) links Claude to outside services and data sources, and it spares you from writing tool schemas manually. These steps cover the tools of a server built with the MCP Python SDK.

**1. Confirm that the capability is a tool.** An MCP server exposes tools, resources, and prompts, the protocol's three core primitives, and MCP clients consume them. Decide which capabilities on your list are tools. For a server that handles documents, a tool that reads a document and a tool that edits one are a reasonable first pair.

**2. Define each tool with a decorator.** The MCP Python SDK uses decorators to define tools. This replaces the JSON schema that you would otherwise write by hand.

**3. Add type hints and Field descriptions.** In the Python SDK, type hints and Field descriptions accompany the decorator as the means of describing a tool in ordinary Python code. Write them for every tool, since no hand-written schema sits alongside them.

**4. Test in the MCP Server Inspector.** The Inspector is built in and runs as a browser-based interface. Its purpose is testing and debugging your server's functionality, so use it to exercise the reading tool and the editing tool.

**5. Build the client side.** With the tools working in the Inspector, write the MCP client that communicates with the server, then add any resources and prompts that the application needs.